**Pointing a phone session at a specific branch**

Oskar, a computer science student, does all his coursework in one repository. To keep his shortcut short, he wrote a link for starting a Claude Code session on his phone that mentions only the branch he wants and leaves the repository out.

That link is incomplete. In a `claude://code/new` link to the Claude mobile app for iOS or Android, the optional `branch` parameter pre-selects a branch in the new-session composer, and it requires the `repo` parameter. The two go together:

```
claude://code/new?repo=anthropics%2Fclaude-code&branch=main
```

Oskar swaps in his own repository in owner/name format and his own branch name, URL-encoding both values. The repository should be in his connected GitHub account, since `repo` is ignored otherwise. His account also needs Claude Code access.